Thirty sample clips went through a subtitle-translation service built on the Claude API, once with the current setup and once with a change. The developer wants to tell the team that the very worst waits improved, based on the slowest clip in each set.

Thirty tasks can't support that claim. The figure in question is p99, which describes the slowest 1 in 100 requests and needs many tasks to measure reliably. A p99 taken from a few dozen tasks is only a hint.

When a developer selects "Slowest, p99" in `/claude-api latency-optimize` with a small task set, the workflow still uses that choice, but it states plainly that the number is a hint. Where the difference between the two setups falls inside the noise, the result is reported as "can't tell." Running more tasks costs API money, and nothing billed runs without the developer's approval.